**Which tool results are left out of token usage?**

A database tool might send 847 records back to a script that Claude is running, and the script might print a one-line summary. On the Claude API, the records themselves add nothing to input or output token usage; the counted parts are Claude's response and the final result of the code execution. This accounting applies to programmatic tool calling, where tools are invoked from code in the code execution container using `code_execution_20260120` or newer. For pricing, the feature follows code execution pricing.